If the local Microsoft 365 connector does not appear in Claude Desktop after its permissions were edited, look in the app's main log for an error that lists the valid scope names. Such an error is written at configuration load when the connector's entry contains a scope name it doesn't recognize. One unrecognized name causes the rejection of the entire entry, since the `scope` field allows only scopes the connector can use.